Noor's company sells creative software with three AI features: a slide and diagram maker, a voiceover generator, and a portrait generator. She wants to know which of them Anthropic would list for Claude users.

Under the Anthropic Software Directory Policy, Software that uses AI models to generate images, video, or audio is excluded from Anthropic's Directories unless Anthropic expressly permits it in writing. That covers video generation and editing, speech-to-speech, text-to-speech and music models, and image models that are not purely design focused, including text-to-image, image editing, and people generation. The voiceover and portrait features fall here.

The slide maker can qualify. Design-focused image software that exclusively creates visual aids (slides, diagrams, charts, UI mockups, logos, or other design assets) is permitted. It may generate images within a design-only workflow, provided Noor's company does not offer standalone image generation as a service in Anthropic's products.